**Looking in the wrong place for editor support**

Dmitri writes backend code in a JetBrains IDE, and his teammate Aiko works in VS Code. Both want Claude Code inside the editor window instead of a separate terminal. Dmitri searches through lists of Claude Code add-ons for an editor integration and finds nothing that matches.

The word "plugin" has misled him. Using Claude Code inside a JetBrains IDE is the job of the JetBrains plugin, and using it inside VS Code is the job of the VS Code extension. Neither is a Claude Code plugin. That term means something different: a directory of skills, agents, hooks, MCP servers, or other components that Claude Code itself installs and loads as one unit. Dmitri needs the JetBrains plugin, and Aiko needs the VS Code extension.